# Practice problems: predicting Inference hooks behavior

Each problem assumes a Claude Enterprise organization whose AI security server gives allow or deny verdicts through Inference hooks. **Enforce verdicts** is on, and **Mode** starts at **Shadow mode**.

**Problems**
1. The server denies a member's prompt. An hour later the server is unreachable while another prompt arrives. What happens to each?
2. **Check files** (beta) is on. A colleague announces that no upload can be refused this week. Is that accurate?
3. The server's logs show prompt frames containing text from files that it allowed. The Owner turns off **Check prompts and tool calls** to stop them. What else changes?
4. The policy now looks right. Which setting makes denials count?

**Solutions**
1. Both requests reach the model. Shadow mode exists so that an organization can observe verdicts on live traffic and refine its policy first. The server gets the chosen checks and replies exactly as it would under enforcement, but neither a deny nor an outage holds a request back.
2. No. A small number of files are refused even in shadow mode when **Check files** is on. One example is a moment when Anthropic can't read the organization's settings.
3. The switch, on by default, does end delivery of extracted file text. It also ends delivery of members' prompts, tool calls, and text that an app places in a message. None of those get checked afterward, so there are no prompt or tool call verdicts left to observe.
4. Change **Mode**, found under **Failure handling**, to either **Allow the request** or **Block the request**. That ends shadow mode, and because enforcement is already on, verdicts apply again.